The enrollments endpoint that the Admin API provides for Claude Academy (Anthropic's courses on using Claude) fits three jobs:

- Showing completed courses in a learning management system
- Matching completed courses against your own list of teams or departments
- Recognizing members who earn a badge

It serves only Claude Enterprise organizations and is unavailable where HIPAA readiness is enabled. If you just want to look at your organization's report and would rather not write code, open **Org reports** in Claude Academy instead.